**Q: If I tell Claude for Manufacturing "yes to all," that approves everything it might change, including things it hasn't listed yet. Correct?**

No. The plugin's `approval-gates.md` states the rule this way: "An approval covers exactly the item that was shown, with its details." Your yes never extends to an item you have not seen, and the file says this holds even when you say "all" or "same for everything." Wide wording therefore reaches only what has already been put in front of you. Anything the skill has not yet shown remains unapproved until it is presented and you agree to it.